Moving a Claude API telemetry destination (an OpenTelemetry export target) to another hostname or port wipes all of its registered headers first, whereas editing just the path keeps them. For a host or port move, supply the headers for the new endpoint together with the new address:

```json
{
  "endpoint_url": "https://otel-new.example.com",
  "headers": {"x-collector-token": "new-value"}
}
```

The address is the OTLP/HTTP base URL, limited to 2048 characters and subject to the rules used on create. It goes in the `endpoint_url` parameter of the beta Update a Telemetry Destination endpoint.